A daily scheduled deployment in Claude Managed Agents (beta) leaves behind a transcript for each session it starts, and those transcripts remain until the developer removes them. Sessions are stateful resources on the platform. Apart from self-hosted Managed Agents under Legacy ZDR, Managed Agents and its scheduled deployments are not eligible for zero data retention (ZDR).